**Q: I run on-call tooling for my team. Is the HTTP trigger for Claude Code routines meant for systems like mine, or am I stretching it?**

That is a typical use. The routine fire endpoint (`POST https://api.anthropic.com/v1/claude_code/routines/{routine_id}/fire`) starts a run of a routine, which is a saved prompt, repository and connector setup in Claude Code on the web. Its usual callers are alerting systems, CI pipelines, and internal tools that need to start a Claude Code session programmatically.

For example, an alerting system can send the alert body in the request's `text` field, and a CI pipeline can call the endpoint when a workflow fails. Keep in mind that the API is experimental, so its shapes, rate limits and token semantics might change.